Claude Models on Google Cloud (Google managed) is an offering that Google itself operates, and it forms part of Google Cloud's Agent Platform. It is one of two offerings that make Claude available on Google Cloud. Once it is set up, a developer has two ways to send requests to Claude through it: the Anthropic SDK or direct HTTP calls with cURL.